**I mounted my repo in a Claude Managed Agents session with a read-write token, and I thought that covered opening pull requests. What am I missing?**

You're missing GitHub MCP server access. The `github_repository` session resource gives filesystem and git access only: the agent can read, edit, commit and push through `bash`. Generating a pull request also requires the GitHub MCP (Model Context Protocol) server, whose `create_pull_request` tool opens the PR. Declare the server in the agent's `mcp_servers` with the URL `https://api.githubcopilot.com/mcp/`, add an `mcp_toolset` entry for it to the agent's `tools`, and pass `vault_ids` at session creation with a vault that contains the GitHub MCP OAuth credential. Keep the repository resource, since the branch is still edited and pushed through it.